**Q: Two headaches with my multiome run: the RNA and ATAC objects report different cell counts, and MultiVI training is unstable. What's going on?**

These are separate problems, and the troubleshooting table in the MultiVI reference of the scvi-tools skill (bio-research plugin, anthropics/knowledge-work-plugins) covers both. It attributes different cell counts to cells missing in one modality, meaning a cell has RNA data but no ATAC data or the reverse. The fix is to use common cells only, as the reference's own pipeline does:

```python
common_cells = adata_rna.obs_names.intersection(adata_atac.obs_names)
adata_rna = adata_rna[common_cells].copy()
adata_atac = adata_atac[common_cells].copy()
```

For training instability, the table names imbalanced modalities as the cause, and its solution is to normalize feature counts.